After asking only for an analysis of a household, a wealth manager sees no offer to dig into a trade plan and wonders if something was skipped. The portfolio-rebalance-review skill in Anthropic's Claude for Financial Advisors plugin tells Claude to offer only the follow-up directions that the run can actually deliver. An analysis-only pass has no plan or memo to go deeper into, so neither is offered. Two other cases involve Step 2b, the risk and stress-test analytics, which run on a portfolio saved to the analytics platform. If Step 2b didn't happen because the platform isn't connected, the analytics are offered as something that could be run, not as something waiting to be shown. If the advisor didn't agree to the save, the close offers neither the analytics nor anything that reads them.